On Claude Opus 5.6, threshold compaction (beta) needs a generous `max_tokens`, because this model writes long summaries and `max_tokens` caps them. The recommended minimum is 16,000. At the `xhigh` or `max` effort level, the minimum rises to 64,000 and the response should be streamed. Threshold compaction is the Messages API feature that summarizes older context at a token threshold, and a limit set too low can truncate or lose the summary with no error.

```python
response = client.beta.messages.create(
    betas=["compact-2026-01-12"],
    model="claude-opus-5-6",
    max_tokens=16000,
    messages=messages,
    context_management={"edits": [{"type": "compact_20260112"}]},
)
```